**Claude called `CronCreate` with `durable: true` in my TypeScript Agent SDK app, and the call was accepted. So the scheduled job is guaranteed to survive a restart, correct?**

Acceptance doesn't guarantee it. On `CronCreate`, the tool that schedules a prompt on a cron schedule, `durable: true` is a request to save the job to `.claude/scheduled_tasks.json` so that it outlasts restarts. Durable scheduling isn't offered in every session. In a session without it, Claude Code still takes `durable: true` but creates the job as session-only.

To learn what happened, read the `durable` field in the tool's output, not the one in its input. The output value tells you whether the job was persisted.